**Reviewing forty pending usage requests in Claude Enterprise looks like forty extra calls to see what each person has spent. With the 60-per-minute limit, that hurts. Any shortcut?**

You can normally skip those lookups. The Spend Limits API attaches a live `spend_summary` to each pending spend limit increase request. It shows the requester's current effective spend limit (the one that actually applies to them) and their period-to-date spend, which is enough to decide on.

Handle the exception, though: `spend_summary` might be `null` if it could not be computed. The member's effective row is also available from `GET /v1/organizations/spend_limits/effective`. On `approved` and `denied` requests the field is `null`. Reading requests takes an Enterprise Admin API key with `read:spend_limits`, in Claude Enterprise organizations only.